# How to get a project's headersHelper running in a claude -p or SDK session

A `headersHelper` is a command that Claude Code runs to generate headers when it connects to an MCP server. Because it is an arbitrary shell command, Claude Code gates it on folder trust. For a server in a project `.mcp.json` or at local scope, the helper runs only after you accept the trust dialog for the project directory the server is declared in.

**1. Look at stderr.** In a `claude -p` or SDK session with an untrusted folder, Claude Code prints one `headersHelper not run` line per server, and the line tells you how to grant the trust. The server still connects, using only its static `headers`.

**2. Rule out trust that doesn't count.** Trusting a parent folder is not enough. Neither is the automatic trust that a `claude -p` or SDK session gets for hooks in settings files.

**3. Grant the trust.** Either accept the trust dialog for that project directory, or skip the dialog by setting `projects["<path>"].hasTrustDialogAccepted` to `true` in `~/.claude.json`:

```json
{
  "projects": {
    "<path>": {
      "hasTrustDialogAccepted": true
    }
  }
}
```

Replace `<path>` with the folder Claude Code keys the trust on.

**Version note.** Older releases were looser. Before v2.1.238, a `claude -p` or SDK session ran the helpers of project and local-scope servers without checking trust at all, and an interactive session ran them once you had trusted a parent folder.